A near-zero corrected count in an engagement census carries a specific meaning for a Claude app's prompt. The census tallies, in transcripts, the artifacts an instruction demands, and the correction removes the prompt's own mentions of each marker. When almost nothing remains, the model is ignoring that instruction. Such text is dead weight: it is nearly free while it stays cached, and deleting it will not cut cost. The near-free status depends on the text being cached.